**Ingestion-time sizing and the server-side alternatives**

Ingestion-time sizing is the practice of truncating tool output, downscaling images and counting tokens before the first Claude API request that carries the content. After that request, the tool result, document or image is never modified. The practice protects preserved thinking on models such as Claude Mythos 5.2 and Sonnet 5.5, where changing an earlier message invalidates the thinking blocks after it. Space can still be reclaimed later through server-side context editing (tool-result clearing, thinking clearing) or server-side compaction, neither of which is treated as an edit.